**Which of our API keys burns the most Claude tokens? Can the usage report slice that way?**

It can, for most organization types. In the Usage and Cost Analytics API, `GET /v1/organizations/analytics/usage` accepts several `group_by[]` dimensions besides `model`, including `api_key_id`, `workspace_id`, `service_tier` and `context_window`. For your question, use the key dimension:

```
GET /v1/organizations/analytics/usage?group_by[]=api_key_id
```

Swap in `workspace_id` to compare workspaces, or `service_tier` to see how much traffic runs on the batch tier. One exception applies: a Claude Enterprise organization can't split by API key, workspace or service tier, so those three groupings aren't available there. A key shared by several projects also blends their traffic into one group.